While developing a Claude Code plugin marketplace, or when an organization places a copy of the marketplace on every machine, Claude Code can be pointed at a location on the local filesystem and needs no remote repository address. The entry goes in `extraKnownMarketplaces`, the setting that registers marketplaces by name. Its `source` object supplies the location in `path` and sets the type to `directory`.